Suppose one group should be able to create calendar events through Claude while another stays read-only. Claude Desktop exposes a write action only if the matching permission, here `Calendars.ReadWrite`, has been selected for the member, so differing selections produce differing abilities. Setting the **Microsoft 365** card at the group scope on the Claude for Government Config page makes this possible. The selection lives under **Access**, the Microsoft 365 connector's permission picker, and selected permissions need Entra approval as well.